**Q: I want to try Claude's structured outputs from cURL. What headers do I need, and can I do it without an API key?**

You can use the access token from your `ant` CLI sign-in. Post to `https://api.anthropic.com/v1/messages` with three headers and your JSON schema in `output_config.format`:

```bash
curl https://api.anthropic.com/v1/messages \
  -H "content-type: application/json" \
  -H "Authorization: Bearer $(ant auth print-credentials --access-token)" \
  -H "anthropic-version: 2026-10-21" \
  -d '{
    "model": "claude-opus-5-6",
    "max_tokens": 1024,
    "messages": [{"role": "user", "content": "Extract the name: John Smith wants a demo."}],
    "output_config": {"format": {"type": "json_schema", "schema": {
      "type": "object",
      "properties": {"name": {"type": "string"}},
      "required": ["name"],
      "additionalProperties": false
    }}}
  }'
```

The command substitution fills in that token. A workload such as a CI job authenticates differently, with a token from Workload Identity Federation. If you do have a Developer API key, it can be sent in place of the token.